**Briefing: the S2S OAuth Basic example in the Zoom plugin**

The Zoom plugin is a partner-built Claude plugin kept in the GitHub repository anthropics/knowledge-work-plugins, under `partner-built/zoom-plugin`. According to its README, it is meant for planning, building and debugging Zoom integrations. It helps choose the right Zoom surface, shape implementations, debug failures and route into the right Zoom references without making the user read the whole doc tree first.

One of its skills is `oauth`, and that skill's examples folder holds a file titled "S2s Oauth Basic", where S2S stands for server-to-server. The full path is `partner-built/zoom-plugin/skills/oauth/examples/s2s-oauth-basic.md`.

Although it sits among the examples, the file contains no code of its own. It is a short pointer page that sends the reader to two places for implementation details. The first is inside the same skill: the link `../concepts/oauth-flows.md`, which resolves to the `oauth` skill's `concepts/oauth-flows.md` file. The second is a set of official Zoom sample repositories on GitHub, listed in this order:

- https://github.com/zoom/oauth-sample-app
- https://github.com/zoom/server-to-server-oauth-token
- https://github.com/zoom/server-to-server-oauth-starter-api
- https://github.com/zoom/user-level-oauth-starter

All four repositories are under the `zoom` account on GitHub. Two of them carry "server-to-server-oauth" in their names, matching the file's title, while the other two are named `oauth-sample-app` and `user-level-oauth-starter`. The file gives only the links and does not describe what each repository contains.